**Decision Guide: Three Questions for Choosing a Multi-Agent Pattern**

Anthropic's April 10, 2026 post "Multi-agent coordination patterns" says the right pattern depends on a handful of structural questions. It carries over a principle from an earlier post, context-centric decomposition: divide work by what context each agent needs, not by what type of work it does. The principle matters here because patterns handle context boundaries and information flow differently.

**How long must workers keep their context?** This separates orchestrator-subagent (a lead agent delegates bounded tasks to subagents that end after reporting) from agent teams (workers persist across assignments).
- Short, focused subtasks with clear outputs, such as code review checks: orchestrator-subagent.
- Sustained, multi-step work, such as a codebase migration: agent teams.
- Subagents that need to retain state across invocations point to agent teams.

**How predictable is the workflow?** This separates orchestrator-subagent from the message bus (agents publish and subscribe to events through a router).
- Sequence of steps known in advance: orchestrator-subagent.
- Workflow that emerges from events and may vary with what is discovered: message bus.
- Conditional logic piling up in the orchestrator to cover more cases points to a message bus, which makes the routing explicit and extensible.

**Do agents need each other's findings?** This separates agent teams from shared state (agents read and write a persistent store directly).
- Separate partitions that do not interact: agent teams.
- Collaborative work whose findings should move between agents in real time: shared state.
- Teammates that need to communicate with each other, beyond sharing final results, point to shared state as the more natural fit.